**Serving a specific Plugin version from the shell**

To make members of a Claude Enterprise organization receive version `pluginver_01KaZmQpRsTuVwXyZ2b4c6d8` of an organization-owned Plugin, post that ID as JSON, authenticated by an Admin API key scoped `write:plugins`:

```bash
curl https://api.anthropic.com/v1/organizations/plugins/$PLUGIN_ID \
    -H 'Content-Type: application/json' \
    -H 'anthropic-version: 2026-10-21' \
    -H "Authorization: Bearer $ANTHROPIC_API_KEY" \
    -d '{
          "served_version_id": "pluginver_01KaZmQpRsTuVwXyZ2b4c6d8"
        }'
```

This is the Plugins API's Update Plugin endpoint. Besides switching versions, it pins the choice, and there is currently no way to unpin it.